After a contractor pasted a credential into a shared chat, the developer of a game studio's build dashboard revoked it and closed the ticket. A week later, a certificate that the credential had registered was still listed as trusted.

That is how a Claude Enterprise MCP tunnel behaves. The tunnel connects Claude to MCP servers in a private network, and Anthropic verifies the customer's proxy against the tunnel's certificate authority (CA) certificates. Revoking the token that added a CA does not remove the CA. It stays trusted until an Owner revokes the CA itself.

The cleanup therefore has two separate parts. Revoke the token, then review **Certificates** on the tunnel's page in Organization settings > Tunnels and have an Owner revoke any CA that shouldn't be there, after ruling out an old CA that an install still serves.